**How do I tell that my federated login to the Claude API actually worked?**

Look at what the token exchange sent back. In Workload Identity Federation, a workload such as a GitHub Actions job presents its identity token and gets a short-lived Anthropic access token in return. When the exchange succeeds, the response has an `access_token` whose value begins with `sk-ant-oat01-`. It also has `expires_in`, which gives the token's lifetime as a number of seconds. Seeing that prefix and that field means the setup is accepted. A refused exchange looks quite different: you get a `401` `authentication_error` whose message reads `Authentication failed`.